**Q: Which comes first when onboarding an end customer for Enterprise Frontier Safeguards on Claude Platform: Anthropic's eligibility list, or the criteria Anthropic approved for us in writing?**

Your written criteria come first. If Anthropic approved your Enterprise Frontier Safeguards (EFS) eligibility criteria in writing, apply them to the customer and record three things: the criteria, the date, and the result. A customer who meets them and also has a direct agreement with you can be marked as eligible without consulting the list. Failing your criteria doesn't end the check, though. In that case, you also look at Anthropic's eligibility list. This order applies only when the approval from Anthropic was given in writing.